An advisor model working under an output cap is told about its budget. In the Claude API's beta advisor tool, where a lower-cost executor model consults a stronger advisor model, the cap comes from the optional `max_tokens` field on the `advisor_20260301` definition. So that the advisor can fit its output toward that cap, the server adds information to the advisor's prompt in the form of a remaining-tokens budget block.